**Q: How do I make the Claude Code self-hosted Agent Proxy sign session requests to AWS as its own identity instead of using a stored key?**

In an entry of the proxy's secrets file, set this in place of the `material` field, which normally names where a secret value comes from:

```
identity: aws_credentials
```

When a credential saved in your organization's settings uses the proxy's AWS identity, the self-hosted Agent Proxy then signs the request as that identity.

It signs only for that entry's `allowed_hosts`, which must be exact hosts, and the secrets file may contain only one such entry. Apply the AWS permission limits first, because by default sessions can make any call the identity is permitted on those hosts. In Kubernetes, give the proxy's pod its own IAM role before adding the entry.